Renewing a customer's access token requires a refresh token, and Claude Platform Linked billing (beta) issues one only when two conditions hold. Your app has **Offline access** turned on, and the customer approved `billing:attribution offline_access`. If you discover a linked customer with no refresh token because their approval left out the second part, you don't have to unlink them. Ask them to approve once more with `offline_access` included, which replaces the existing connection between their Claude organization and your user profile.